**Three responses to `stop_reason` `max_tokens` (Claude API with thinking)**

`max_tokens` as a `stop_reason` tells you that Claude's thinking and text jointly hit the request's output limit. The remedy depends on what happened:

* **The request needed the reasoning:** set a higher `max_tokens`.
* **The request didn't need it:** reduce effort, the setting that governs how much Claude reasons.
* **Thinking took the whole limit:** use Resumable Messages, which lets Claude carry on with the same reasoning in another request.